A QA tester builds a sample page to learn which elements can be hidden from an agent during shared browsing. She gives one CSS class to a paragraph, a text field, a select menu, a picture and a hyperlink, then compares the customer and agent views.

The feature under test is privacy masking in the Zoom Cobrowse SDK, which hides fields from agents and is configured with CSS selectors:

```javascript
const settings = {
  piiMask: {
    maskType: "custom_input",
    maskCssSelectors: ".pii-mask, #ssn"
  }
};
```

According to the `zoom-cobrowse-sdk` skill in the partner-built Zoom plugin (anthropics/knowledge-work-plugins), masking supports text nodes, form inputs and select elements. It does not support `<img>` elements or links. Her paragraph text, text field and select menu are supported types, while the picture and the hyperlink are not, so she records those two as known limits.